**Q: Web search seems like a tool thing, so I assumed toggling it would trash the tools cache on Claude. Correct?**

A: It's the other way around. In Claude prompt caching, enabling or disabling web search modifies the system prompt. The tools cache survives, while the system cache and the messages cache after it are invalidated, following the `tools` → `system` → `messages` hierarchy.

The speed setting has the same footprint: switching between `speed: "fast"` and standard speed invalidates the system and messages caches and leaves the tools cache valid. What does clear all three levels is modifying your tool definitions. For steady cache hits, keep web search and speed unchanged across requests that share a prefix.